**Personal data in Computer use, mobile dictation and location**

Three feature-level privacy questions have separate articles from Anthropic: which personal data Computer use will process, which personal data is collected when someone uses dictation on the Claude Mobile Apps, and whether Claude uses the location of a customer's team members. They are filed with the material for the API, the Console, and the Team and Enterprise plans, in the Anthropic Privacy Center collection called Commercial Customers on privacy.claude.com.